New QuickBooks users often skip the business profile setup, leaving details such as industry and business name unfilled. The gap shows up when Claude tries to pull profit and loss (P&L) data, because the QuickBooks connector answers with an error:

```
profile_info_required
```

Anthropic's Small Business plugin records this behavior in the gotchas reference of its content-strategy skill, which describes the result as a dead-end error that frustrates the user.